`archive` is the form field that carries the `.zip` file in a request to Validate Plugin Marketplace Archive (`POST /v1/organizations/plugin_marketplaces/validate_archive`). The body is `multipart/form-data`, and curl attaches the file like this:

```bash
-F 'archive=@/path/to/archive'
```

The part needs a filename, DEFLATE or STORE compression, and a size of at most 32 MB. A missing filename, a second archive part or any other form field gives a 400, and a larger archive gives a 413. The Plugins API is for Claude Enterprise only, not Claude Platform (Claude Console) or HIPAA-readiness organizations.